**Q: New Claude API features usually mean a beta header for me, so I went looking for one for async tools and came up empty. Is returning `"running"` really all there is?**

Async tools on the Messages API have no beta header of their own, so there is nothing to find. One more piece is required, though: the request's `tools` must declare the wait tool next to your custom tools.

```json
{ "type": "wait_20261101", "name": "wait" }
```

Claude (for example `claude-opus-5-6`) calls `wait` when it has nothing else to do or say until a result arrives, and your application answers that call. The setup is the wait tool in `tools`, a `tool_result` with `status: "running"` sent right away, and another `tool_result` for the same call later.